# Glossary of literal values for EFS platforms on Amazon Bedrock

Enterprise Frontier Safeguards (EFS) keeps retained Claude prompts and responses in storage that the customer controls. A platform is a company that serves Claude to its own end customers, here through Amazon Bedrock, and gives each EFS end customer one Bedrock project linked to one user profile.

**`additionalModelRequestFields`**: Where `Converse`, streaming or not, takes `user_profile_id`. The project travels as `projectIdentifier` in the body.

**`anthropic-workspace-id`**: The header that carries the project ID in a Messages API request on Bedrock, streaming included. The `user_profile_id` goes in the body.

**`customer_managed`**: The storage destination used when the bucket and KMS key are saved. They are saved on each project and not on the platform's account:

```bash
aws bedrock put-project-data-retention-storage \
  --project-identifier "$PROJECT_ID" \
  --model-provider anthropic \
  --storage-destination customer_managed \
  --storage-configuration "kmsKeyArn=arn:aws:kms:us-east-1:111122223333:key/1234abcd-12ab-34cd-56ef-1234567890ab,s3BucketArn=arn:aws:s3:::amzn-s3-demo-bucket,s3BucketOwner=111122223333" \
  --region us-east-1
```

**`other`**: The policy category to report when a Safety Case (possible misuse found by automated review) is a violation but none of the Case's categories fits.

**`passthrough`**: The access type to set on the user profile of an end customer who buys API access from the platform. An end customer who serves Claude to customers of their own needs a different change: two user profiles, because EFS covers only their internal use.

**`s3BucketOwner`**: In the command above, the ID of the account that owns the bucket.

**`violation`**: The `determination` in a Safety Case response that confirms misuse. The response's `policy_categories` then lists the Case's categories that the reviewer confirmed, four at most.